**Worked example: three requests to the Microsoft 365 connector in Claude Desktop on third-party (3P)**

Consider an employee whose company uses Claude Desktop on third-party (3P), the version that routes model inference through a provider the company has configured. It is shortly after the Dec 10, 2026 update to the built-in Microsoft 365 connector. The admin has used the connector's scope setting, which determines the additions users can use, to allow SharePoint lists and pages and contact details in people search. Some company computers do not yet have version 19.9903.0 of the Claude desktop app.

*Request one: look up a coworker's contact details.* The update added this ability to people search, and the admin has allowed it in scope, so the employee can find the details through the connector.

*Request two: change an entry in a SharePoint list.* Scope permits work with lists. With default settings in place, the employee is asked to confirm before the list is changed. The same default prompt would appear before a SharePoint page was changed, or before a list or page was published.

*Request three: work with OneNote.* This one has to wait. Admins turn on OneNote by adding its new permissions to scope, and they do so only after every computer in the organization has version 19.9903.0. Because some machines lack that version, the admin has not added the permissions.

Two separate controls shaped these outcomes. The admin's scope choices decided what was available at all, and the default confirmation gave the employee a say before SharePoint content changed.